`@anthropic-ai/claude-agent-sdk-linux-x64-musl` is the TypeScript Agent SDK platform package to remove from a container image when both Linux variants were installed and the app runs on glibc on x64:

```bash
rm -rf node_modules/@anthropic-ai/claude-agent-sdk-linux-x64-musl
```

The general rule is to delete whichever platform package doesn't match the libc (glibc or musl) where the app runs. On a development machine the deletion is temporary, since Yarn reinstalls the package on the next dependency change.